Customers keep telling Diego, a front-end developer, that a page in his app breaks, and he wants to pull the errors that Datadog recorded for that application. The data he needs is RUM, Datadog's record of sessions, views, actions, errors and resources.

The endpoint reference in the `datadog-api` skill, from the datadog plugin in Anthropic's claude-tag-plugins repository, lists `POST /api/v2/rum/events/search` for searching RUM events. The body has three top-level fields, with the query and the time window inside `filter`:

```
{"filter":{"query","from","to"},"sort","page"}
```

The reference gives this example query, where `<id>` is the application's ID:

```
@type:error @application.id:<id> @error.source:source
```

For `from` and `to`, v2 filter objects accept `now` or `now-1h`, ISO-8601, or Unix milliseconds. Diego can send `now-1h` and `now` to cover the last hour.